**SessionStart hook for large downloads in Claude Code cloud sessions**

A SessionStart hook can take over the largest downloads from a Claude Code cloud environment's setup script. The setup script has roughly five minutes to build the environment cache, and big downloads often push it past that limit. Move them out of the script and have the SessionStart hook launch them in the background. The cloud session then becomes usable while those downloads are still finishing, and the setup script has less to do within its budget.